Claude Mythos Preview has its own wording for the error that refuses disabled thinking. The Claude API returns it as a 400 `invalid_request_error`:

```text
"thinking.type.disabled" is not supported for this model. Thinking defaults to adaptive mode when not specified; use "thinking.type.enabled" with "budget_tokens" for extended thinking.
```

The message states that `"disabled"` is unsupported, that an unspecified `thinking` field yields adaptive mode, and that `"enabled"` with `budget_tokens` yields extended thinking. Because Claude Mythos Preview always thinks, the practical fix is to leave out `thinking` and lower effort.